`initial_events` is the array in a Create Deployment request that supplies the task for each session. It belongs to the Managed Agents beta of the Claude API (`POST /v1/deployments`), takes 1 to 50 events, and those events go to each session immediately after creation. A typical entry is a `user.message` event whose `content` array holds a text block:

```json
"initial_events": [
  {
    "type": "user.message",
    "content": [
      {"type": "text", "text": "Compile yesterday's orders into report.md."}
    ]
  }
]
```